Teachers trying a classroom seating-chart tool are turned away on Claude's approval page with "Can't sign in to" and the tool's name, while the company's own staff get through.

With signing in with Claude, which is in beta, people outside the Claude Console organization see that message when the OAuth app's **Who can link** setting is limited to the organization. Opening the app to other people fixes it, and the outcome depends on approval. If Anthropic has approved the app, anyone can sign in after a few minutes. If it hasn't, only test users can sign in until it does.

The unapproved case also affects staff: members who aren't test users lose sign-in when the app is opened. Up to 10 can keep access if the developer adds them as test users in the same save.